**Design note: from Claude's host context to an MCP App's CSS**

The aim of host theming is an MCP App that looks like part of the Claude conversation, not a box embedded in it. A transparent background combined with host-supplied colors for text and borders achieves that, and the widget follows light or dark mode automatically.

Claude supplies the values in `hostContext`, sent during the `connect()` handshake. Each theming field has a matching helper in `@modelcontextprotocol/ext-apps`:

- `theme`, either `"light"` or `"dark"`, goes to `applyDocumentTheme(theme)`, which sets `<html data-theme>` along with the root `color-scheme`. Selectors such as `[data-theme="dark"]` and `light-dark()` values then resolve correctly.
- `styles.variables` goes to `applyHostStyleVariables(variables)`, which places every entry on `:root` as a CSS custom property.
- `styles.css.fonts`, the `@font-face` rules for Anthropic Sans, goes to `applyHostFonts(fontCss)`, which injects them once.

The variables belong to these families: `--color-background-*`, `--color-text-*`, `--color-border-*`, `--color-ring-*`, `--font-*`, `--border-radius-*` and `--border-width-*`. Once they are on `:root`, the stylesheet references them, with fallbacks so the widget stays readable outside a host:

```css
body {
  font-family: var(--font-sans, system-ui, sans-serif);
  color: var(--color-text-primary, light-dark(#141413, #faf9f5));
}
```

Fonts need one server-side permission. Anthropic Sans comes from `https://assets.claude.ai`, and `applyHostFonts` can load it only when the UI resource's `_meta.ui.csp.resourceDomains` includes that origin. Entries in `resourceDomains` are also added to `script-src` and `style-src`, so the list should contain only origins trusted to serve executable code.